Two rules govern where and how commits get pushed when Claude runs on a GitHub issue or pull request. Pushes go only to the branch where Claude was invoked, which is its own branch or the PR branch. Force pushes and other destructive operations are excluded, along with merging branches and rebasing. What remains is creating commits and pushing them, which is how the FAQ of anthropics/claude-code-action describes Claude's configuration in the Claude Code GitHub Action.